**Annotated walkthrough: the frontmatter and setup call of the `/ralph-loop` command**

The Ralph Loop plugin (anthropics/claude-plugins-official) gives Claude Code a command, `/ralph-loop`, that starts a loop in which the same prompt is fed back to Claude repeatedly. Its command file opens with frontmatter, the block of settings between two `---` lines:

```yaml
---
description: "Start Ralph Loop in current session"
argument-hint: "PROMPT [--max-iterations N] [--completion-promise TEXT]"
allowed-tools: ["Bash(${CLAUDE_PLUGIN_ROOT}/scripts/setup-ralph-loop.sh:*)"]
hide-from-slash-command-tool: "true"
---
```

**`argument-hint`** sets out what a user passes to the command. A task prompt is the first part. Two optional flags can follow it: one for a maximum number of iterations (`--max-iterations N`) and one for a completion-promise text (`--completion-promise TEXT`), the statement that Claude may output only when it is true.

**`allowed-tools`** holds a single entry. That entry is a Bash pattern for the plugin's own setup script, `scripts/setup-ralph-loop.sh` under `${CLAUDE_PLUGIN_ROOT}`. No other tool appears in the list.

**`hide-from-slash-command-tool`** is set to the quoted string `"true"`.

Below the frontmatter, under the heading "Ralph Loop Command", the file says "Execute the setup script to initialize the Ralph loop:" and follows that line with a block marked `!`:

````markdown
```!
"${CLAUDE_PLUGIN_ROOT}/scripts/setup-ralph-loop.sh" $ARGUMENTS
```
````

The three parts fit together. The hint describes the arguments, `$ARGUMENTS` passes the user's arguments on to the setup script, and the script invoked in the `!` block has the same path as the one named in `allowed-tools`. A user who types a prompt with `--max-iterations` or `--completion-promise` therefore has those options delivered to the setup script along with the prompt.